A new hire at a small fitness-coaching company is asked to sketch, for the next team meeting, how their mobile app's in-app meetings are put together from JavaScript down to the phone's operating system. He wants an accurate stack, top to bottom.

The architecture notes for the Zoom Meeting SDK for React Native, in the partner-built Zoom plugin of the anthropics/knowledge-work-plugins repository, list four layers:

1. The JS API layer is the package `@zoom/meetingsdk-react-native`.
2. The context/hook layer consists of `ZoomSDKProvider` and `useZoom`.
3. The native module layer is `RNZoomSDK`, in Objective-C on iOS and Java on Android.
4. The Zoom native SDK layer is MobileRTC on iOS and ZoomSDK on Android.

The stack takes this shape because the React Native package wraps Zoom's native Meeting SDKs. His sketch can show the top two layers once and split the bottom two into an iOS column and an Android column.